The Usage, Cost and Rate Limits tabs were released in Anthropic's Developer Console on June 27, 2024. Together, the three tabs showed API usage, billing details and rate limits. The release date and the tab names were reported in the evaluation answers of the Claude Cookbook guide "Retrieval augmented generation", which was published on July 2, 2024.